About 4 minutes is how long Claude's script waits for your application to answer a tool call it made from code. This applies to programmatic tool calling on the Claude API, which needs `code_execution_20260120` or a later version. After that window, the failure is written to the `stderr` field of the `code_execution_result`, for example `TimeoutError: Calling tool ['query_database'] timed out (no response after 270s).` alongside a `return_code` of 0. A retry of the call typically follows once Claude sees the message. The exception raised by the pending call is `TimeoutError`.